**Code review: a PostToolUse hook that tallies subagent usage in Claude Code**

The Python hook under review matches the `Agent` tool, which spawns a subagent, and reads the `tool_response` that Claude Code passes after the call.

```python
import json, sys

resp = json.load(sys.stdin)["tool_response"]
row = {
    "agent": resp["agentId"],
    "run_tokens": resp["totalTokens"],
    "models": resp["modelsUsed"],
}
```

**Comment 1: `run_tokens` is mislabeled.** `totalTokens` adds the input, output, and cache tokens of the subagent's last API request and nothing earlier. The `usage` object has the same limit: its `input_tokens`, `output_tokens`, `cache_creation_input_tokens`, and `cache_read_input_tokens` break down that one request. For token or cost rollups across subagents, use the token and cost counters filtered to `query_source` `"subagent"`.

**Comment 2: background subagents crash this code.** The tool returns as soon as a task moves to the background, either immediately for a background launch or at the transition when Claude Code backgrounds a foreground task mid-run. That response has `status: "async_launched"`, `agentId`, `description`, `prompt`, `outputFile`, and `resolvedModel`, with no usage fields, so `resp["totalTokens"]` raises an error. Branch on `status`, which is `"completed"` for foreground subagents.

**Comment 3: `modelsUsed` is conditional.** It appears only when the model was swapped mid-run, listing models in order with consecutive repeats collapsed. Use `.get()`.

**Comment 4: useful fields go unused.** A completed foreground result also offers `resolvedModel`, `totalDurationMs` (wall-clock time), `totalToolUseCount` (tool calls other than `SubagentHandback`), and `content`, which holds the final text blocks or a brief note when the report went through the `SubagentHandback` tool.

```python
row = {"agent": resp["agentId"], "model": resp["resolvedModel"]}
if resp["status"] == "completed":
    row["final_request_tokens"] = resp["totalTokens"]
    row["ms"] = resp["totalDurationMs"]
    row["tool_calls"] = resp["totalToolUseCount"]
    row["swaps"] = resp.get("modelsUsed")
```